A university research computing group shares a Kubernetes cluster where a quota caps how much memory each team can use. The group upgrades self-hosted Claude Managed Agents from 0.18.0 to 0.20.0, and the servers never come up.

Release 0.20.0 needs 6 GiB allowed for each server. Where a quota or policy caps memory below that, the server doesn't start. One fix is to have the cluster administrators raise the allowance to 6 GiB per server.

If the cap can't move, set `server.resources.limits.memory` to `4Gi`, which keeps the old limits on both memory and session size:

```yaml
server:
  resources:
    limits:
      memory: 4Gi
```

This is a chart value, so it sits outside `server.config`. Make the edit in the new release's values file before the maintenance window.